# Code Review: An MCP Server That Remembers Its Connection

**Change under review:** a Model Context Protocol (MCP) server written in TypeScript and targeting specification 2026-07-28. The names below are the author's own application code, not SDK calls.

```typescript
// Filled from the first request seen on each connection
const versionByConnection = new Map<string, string>();

// "The job this connection started most recently"
const currentJobByConnection = new Map<string, string>();
```

**Comment 1, blocking: `versionByConnection`.** This map saves the protocol version from the first request and reuses it for later ones. Servers MUST NOT rely on prior requests over the same connection to establish context, and that covers protocol version, capabilities and client identity. Each request supplies this metadata in its own `_meta` field, so read it there every time and delete the map.

**Comment 2, blocking: `currentJobByConnection`.** The follow-up handler assumes that a request refers to whichever job the connection last started. State that spans multiple requests, such as a long-running task or an application-level handle, MUST be referenced by an explicit identifier that the client passes on each request. Key the job store by that identifier.

**Comment 3, the shared cause.** Both maps treat a connection as a session. An open connection, including a STDIO process, is neither a conversation nor a session. Clients may interleave unrelated requests on one transport, so two conversations could overwrite each other's entry in `currentJobByConnection`. A server must not use connection or process identity as a proxy for conversation or session continuity.

**Reviewer summary.** MCP is a stateless protocol, in which everything needed to process a request is contained in that request. The handlers should process each request independently and infer nothing from earlier ones, even those on the same connection or stream. Changes requested.